Complex re-prediction, step 3 of binder-gauntlet in Anthropic's `life-sciences` repository, is a GPU step that refolds each candidate as a two-chain complex with the target. There is one run per predictor per batch, and models and confidence files go under `predictions/<predictor>/<batch>/`. The step uses two or three structure predictors that see the problem differently, chosen from whichever of ESMFold2, Protenix, AlphaFold2-multimer (through ColabFold), Boltz-2 and Chai-1 are installed. One more predictor is kept back for step 6, the final pass.